The Microsoft Clarity plugin in the Claude marketplace, described as an MCP server for Microsoft Clarity, provides three tools. Its listing gives them in this order:

- `list-session-recordings`
- `query-documentation-data`
- `query-analytics-data`

The tool names match the three areas that the listing says the plugin gives AI systems access to, which are session recordings, documentation and project analytics.